**Old "no narration" rule and Claude Fable 5.1**

*My agent's prompt has a line telling the model to keep commentary to a minimum between tool calls. On Claude Fable 5.1, users now wait through long turns with hardly any status text. Can I just append "give updates"?*

Do two things, in order. First delete the line that limits commentary, along with any other instruction that holds updates back. Then request updates explicitly, for example by telling Claude Fable 5.1 to write short progress notes for the user as it works.

Both steps matter because Claude Fable 5.1 tends to write few progress updates during long tool-calling turns, meaning turns in which it makes many tool calls. The Claude Fable 5.1 prompting guide covers this under "Ask for user-facing progress updates."